When a subdomain connection issue stops a Zoom Virtual Agent login from succeeding, the place to look is Virtual Agent preferences. Two items there need verifying: the allowlist of subdomains and the environment settings. The Zoom plugin for Claude gives this recommendation in its troubleshooting page "Common Drift and Breaks", which files the problem under the heading "Subdomain/Login Failures".